A raw dict and a model class can be passed under the same argument name in `anthropic` Python SDK 0.x code, yet only the dict is touched by the move to 1.x. Helper calls that receive the class keep their argument exactly as written. Searching for the argument name and reading each value separates the cases: a value written as `{...}` belongs on the upgrade checklist, and a value like `Model` on a helper call does not. The argument in question is `output_format`.

```bash
rg -n -F output_format
```